**`enforcement_status` on a Claude API user profile**

`enforcement_status` is a field of the `BetaUserProfile` object that the Claude API's beta endpoint `POST /v1/user_profiles` returns. A user profile records an entity that a platform serves through the API, such as one of its end users. The field holds one of four values: `unrestricted`, `pending`, `restricted` or `banned`. Anthropic computes it from the enforcement actions open on the profile and from any identity check under review. Responses under the `user-profiles-2026-09-04` beta header and earlier ones omit the field.

```json
{
  "enforcement_actions": [],
  "enforcement_status": "unrestricted"
}
```